**Workflows in Claude Code: resuming a stopped run**

Workflows are a Claude Code feature that splits a big job across many agents. Since the week of December 7–11, 2026, a workflow that failed or that the user stopped can be resumed rather than begun again from scratch. The user presses `p` in `/workflows` to pick it back up. Anthropic described the change in its December 12, 2026 changelog.